**Q: An external MCP server I use returns `resource_link` blocks from its tools. Does the Python Agent SDK expose them as structured data, and from which version?**

Yes. When a tool on an external MCP (Model Context Protocol) server returns a result containing `resource_link` blocks, the `tool_use_result` dict on the `UserMessage` has a `resourceLinks` key. Its value is a list of dicts whose keys match the TypeScript `SDKMcpResourceLink` type.

```python
links = (message.tool_use_result or {}).get("resourceLinks", [])
```

The key needs Python Agent SDK 0.2.150 or later together with Claude Code v2.1.257 or later. The CLI bundled with that SDK version already satisfies the Claude Code requirement. Results without links and results from subagents don't have the key, which is why the snippet uses `.get()`.